Evaluation dimensions for Agent Skills, the instruction packages used by Claude, each have a typical failure:

* **Triggering accuracy:** the Skill fires on every spreadsheet mention, even when the user just wants to discuss data
* **Isolation behavior:** the Skill references files that don't exist in its directory
* **Coexistence:** a description that is too broad steals triggers from existing Skills
* **Instruction following:** Claude skips validation steps or uses wrong libraries
* **Output quality:** generated reports have formatting errors or missing data